The portfolio-rebalance-review skill in Anthropic's Claude for Financial Advisors plugin forbids reshaping holdings to make a failed save succeed. If the write to the analytics platform fails, Claude is to report what the platform said, skip the analytics for that review and keep Step 1's data. It must never drop a position, merge holdings, substitute a proxy the advisor didn't name or adjust a weight to get past the rejection. Where only one account is rejected, Claude offers to leave it out, with the total visibly adjusted, and analyze the rest; the advisor decides.